Suppose Claude has started on a request in a Slack thread and you realize it needs extra background, or you want it to change course. Post a reply in that thread; there is no need to tag Claude again, because it reads each reply there. Claude Tag, the Slack workspace membership for Claude, handles follow-ups and corrections this way.